**One ID in my batch wasn't created by anyone on staff. Bug in my code?**

*New to the Admin API. My loop sets `cost_code` on our claude.ai projects, and it works everywhere except one project that claude.ai apparently set up for one of its own features. That one gives `404`.*

That result is expected. Projects that claude.ai creates for a feature of its own are outside the reach of the Admin API project tag endpoints, and any request for one fails with a `404` error, whether it reads tags or sets them. Leave that project out of the loop. The endpoints, which are in beta for eligible Claude Enterprise organizations, give the same error for deleted projects, other organizations' projects, and projects protected with trusted devices, among others.